**Allowing one or several organizations in a Claude Desktop profile**

When more than one Claude organization should be allowed on a managed Claude Desktop device, their IDs go into a single string that holds a JSON array, for example `["ID-1","ID-2"]`. When only one organization is allowed, the ID is typed alone, leaving out braces and quotation marks. In both cases the value belongs to the `forceLoginOrgUUID` key in the device's managed profile, which restricts standard Claude Desktop sign-in.